# Roll back or fix forward? A note for release managers

Suppose that yesterday's deploy reworded the `system` prompt of an assistant built on `claude-fable-5-1`, and conversations in progress now return a 400 from the Claude API: a thinking block "is bound to a different conversation". On models with preserved thinking, a prefix check rejects thinking blocks whose preceding content changed after Claude wrote them.

**Rolling back.** A recent change can be undone. Restore what the code altered, and the thinking from before the deploy becomes valid once more. Thinking that Claude generated after the deploy now fails the check. Either remove those newer blocks, or continue sending `thinking.block_binding.prefix_mismatch_behavior` set to `"drop_block"`, which makes the API discard invalid blocks. That setting requires the beta header `anthropic-beta: thinking-binding-controls-2026-08-01`, and it can cost more and affect output quality and latency.

**Fixing forward.** The durable repair is an append-only integration, which leaves earlier content alone. It takes three steps:

1. Locate the change. The error can name it. To find the code responsible, run `claude update`, then open Claude Code in the repository and run the command below. A manual search is the other route.

   ```text
   /claude-api preserved-thinking-migration
   ```

2. Stop making the change, and deliver the new information as an update at the end of the conversation. As long as the code keeps changing earlier content, new conversations can hit the error too.
3. Give every running conversation the `system` and `tools` values from its own last successful request.

Step 3 is per conversation. In this example, a chat whose last success used the old prompt keeps the old prompt, and one whose last success used the reworded prompt keeps the reworded one.